**Deciding between `roles/claude.user` and `roles/claude.viewer`: where to check**

An administrator is adding a teammate to a Google Cloud project whose Claude requests go to `claude.googleapis.com`. Three roles can grant access there, `roles/claude.admin`, `roles/claude.user`, and `roles/claude.viewer`, and the administrator also wants to know which audit log types exist. That host identifies the Anthropic managed offering, which has its own IAM roles, distinct from the Agent Platform roles of the Google managed offering. Its permissions, roles, and audit log types are documented together at https://platform.claude.com/docs/en/api/claude-models-on-google-cloud-anthropic-managed-iam-permissions, under the title "IAM permissions for Claude Models on Google Cloud (Anthropic managed)".